**I never got the reply, yet the API refuses my resend**

*This puzzles me. The Wi-Fi blipped during a streamed turn on a Claude message thread, and resending the identical request gave an error. From my side that turn never happened!*

The server may see it differently. Your connection might have dropped while the response was still being generated, or after the server had already saved it. On message threads (beta on the Claude API), that is why a retried continue request, the kind carrying only new messages plus `previous_message_id`, can come back with `thread_continue_in_flight` or `thread_already_continued`.

After either error, send the full conversation from your own records in a new request with `"thread": {"type": "create"}`, including `system` and `tools`. Replaying your exact copy is safe. Continue from the new response `id`.